**I have full cluster access, so I assumed I could do the whole CA replacement solo. It's a Claude Enterprise MCP tunnel with a server certificate we supply. Am I missing something?**

Cluster access doesn't cover two of the steps, which need an Owner (Owner or Primary Owner) in claude.ai.

1. **Adding the new certificate authority (CA) to the tunnel.** This comes after you create the CA and before you deploy any server certificate from it.
2. **Revoking the old CA.** The Owner does this under **Certificates** on the tunnel's page, choosing the CA with the old fingerprint, and only once the tool-call test passes.

Between those points you renew certificates, stop serving the old one and test. An early revocation makes requests fail immediately on installs still using the old CA.